**Effort levels for Claude Opus 4.7 in Claude Code, compared**

Claude Code lets users choose an effort level for Claude Opus 4.7. The table summarizes Anthropic's guidance of April 16, 2026 for each one.

| Level | Suited to | Anthropic's note |
|---|---|---|
| low, medium | Cost-sensitive, latency-sensitive or tightly scoped work | Less capable on harder tasks than at higher levels, yet ahead of Opus 4.6 at the same level, sometimes with fewer tokens |
| high | Concurrent sessions, or spending less without a large quality drop | Balances intelligence and cost |
| xhigh (default, recommended) | Most coding and agentic uses | Strong autonomy and intelligence without the runaway token usage max can produce on long agentic runs |
| max | Testing the model's maximum ceiling in evals; extremely intelligence-sensitive, non-cost-sensitive uses | Diminishing returns; more prone to overthinking |

The xhigh level was new. It sits between high and max, and its purpose is to give users more control over how reasoning is traded against latency on hard problems. Anthropic made it the default for Opus 4.7 in Claude Code and said that existing users who had not manually set an effort level would be upgraded to it automatically. Those users can still change the level themselves.

Anthropic singles out intelligence-sensitive tasks as the clearest cases for xhigh, naming the design of APIs and schemas, the migration of legacy code and the review of large codebases.

The comparison between xhigh and max matters most on long runs. At max, Opus 4.7 does squeeze out additional performance on genuinely hard problems, but Anthropic advises using that level deliberately, given its diminishing returns and greater tendency to overthink.